Mechanics chat with a car diagnosis assistant for dozens of turns, adding symptoms and test readings as they go. To reuse the earlier part of each conversation, the developer wrote a helper that finds the newest message, removes the old marker and attaches a fresh one before every call. It has broken more than once.

Automatic caching, launched for the Messages API on February 19, 2026, took over that chore. A developer added a single `cache_control` field to the request body, and the system cached the last cacheable block automatically. As the conversation grew, the cache point moved forward by itself, with no manual management of breakpoints, the markers that say where caching applies. For the diagnosis assistant, one field in the request body replaces the helper. At launch, the feature was available on the Claude API and Microsoft Foundry.